**`invalid_target` or `invalid_grant` when an assertion fails validation**

When a Claude connector's authorization server turns down a token request because a validation check failed, the error code depends on what failed. A bad `resource` parameter calls for `invalid_target`, while every remaining check failure calls for `invalid_grant`. The checks in question apply to the signed JWT identity assertion and must be run in sequence each time a token is requested: Issuer, Keys, Signature, Type, Audience, Client, Subject, Time, Replay, then Resource. Together these ten make up assertion validation in Enterprise Managed Auth, available on Claude Team and Enterprise plans.